Success metrics for a Claude Cowork rollout answer three questions, and the answers should improve week over week. "Are people using it?" looks at the gap between "has access" and "has delegated a task." "How deeply?" asks whether users are actually completing work or just chatting. "Is it paying off?" looks beyond "time saved" to whether Cowork is being used for work that matters.